A platform engineer at a logistics firm runs a script that removes five old storage entries from his Claude organization. Three vanish immediately and two come back with errors, which makes him suspect a bug in his loop.

The loop may be fine. Delete External Storage, the beta Claude API endpoint at `DELETE /v1/organizations/external_storage/{external_storage_id}`, erases storage on the spot only when two conditions hold together. First, the storage must be pending configuration, available, or active but never attached. Second, it must not be listed by an Enterprise Frontier Safeguards workspace policy. Everything else receives an HTTP 400 whose message says what to do next, so his script should print that message for each failure. He should also treat a 400 on `draining` storage with care, because that response can mean the delete began a removal that can't be undone.